Monitoring, for a non-promptable Claude offering, pays attention to replies and to people. On the reply side, the builder watches for Claude output that goes past the limit the product enforces. On the people side, anyone who repeatedly tries to get around the limit is throttled or blocked. It is one of five guardrails meant to keep such limits working.